An access administrator, Jun, gets a ticket from a developer asking for Claude Console access. The company's laptops are set up so that Claude Code accepts only sign-ins to the company's own organization, and Jun assumes that lock would apply here too.

That lock is the Claude Code setting `forceLoginOrgUUID`, which holds the organization ID. In the example `settings-hipaa.json` from the anthropics/claude-code repository, an administrator replaces its placeholder with that ID, and until it matches, Claude Code exits at startup for every claude.ai sign-in. The check stops there: `forceLoginOrgUUID` checks claude.ai sign-ins only and doesn't cover Claude Console sign-ins. For that reason the HIPAA settings example README advises not giving developers Claude Console access. Following that advice, Jun declines the ticket and explains the gap to the developer.